**Q: MCP client or MCP server: which one do I build?**

It depends on whether you are offering a service or connecting to one. With the Model Context Protocol (MCP), you build an MCP server to expose your service to other developers. You build an MCP client to connect to MCP servers that already exist. For example, if you run a service and want other developers to reach it, write the server. If the servers you need are already available and your application has to talk to them, write the client. Claude Academy's course "Building with the Claude API" notes that real projects typically implement one or the other, although its CLI chatbot exercise builds both for learning.